Priya runs operations for a small freight brokerage and has built an agent that fills in carrier booking forms on her desktop. She shrinks each screenshot before sending it, and now every click lands the wrong distance from its button.

Anthropic's May 13, 2026 guide "Best practices for computer and browser use with Claude" explains why. Claude's Computer Use API returns click coordinates in the display resolution she specified, so her code must convert them back to the real screen before clicking:

```python
# Your screen is screen_w x screen_h
# You sent a screenshot resized to display_w x display_h
scale_x = screen_w / display_w
scale_y = screen_h / display_h

screen_x = int(api_returned_x * scale_x)
screen_y = int(api_returned_y * scale_y)
```

The guide, written for Opus 4.6, Sonnet 4.6, Haiku 4.5 and Opus 4.7, warns that skipping this step offsets every click consistently. The same happens if `display_width_px` / `display_height_px` don't match the dimensions of the image actually sent.